**Adding text after the Claude Code spinner's word**

A line like `Thinking · tool calls: 2…` shows Claude Code's normal animated spinner with a mod's text appended. The mod doesn't redraw the spinner to get this. Its JavaScript `ui.render` hook, filtered on `{ component: 'Spinner' }`, copies the event, overrides `suffix` with text built from a `calls` counter kept by another hook, and hands the copy on. The same technique changes one detail at other sites Claude Code draws: call `next` with modified `props`.

```javascript
return next({ ...e, props: { ...e.props, suffix: ' · tool calls: ' + calls + '…' } })
```